A product manager named Hana wants to demo the complete support interface to her team, with every panel visible. Scanning the project's script list, she sees two commands that seem alike and wonders whether she needs the longer one. The project is the Claude Customer Support Agent quickstart in the anthropics/claude-quickstarts repository.

Either command works. In this quickstart, `npm run dev` runs the full app with both the left and right sidebars, which is the default, and `npm run dev:full` is the same as `npm run dev`. Building follows the same pattern: `npm run build` builds the full app with both sidebars by default, and `npm run build:full` is the same as `npm run build`.

For her demo, Hana runs:

```bash
npm run dev
```

and then opens `http://localhost:3000` in her browser to see the app with both sidebars.